A ski resort's concierge chatbot has been gluing lift closures onto the end of whatever the guest typed, so the resort's own words arrive in the request as if the guest had said them. The developer wants those updates to come from the operator, meaning the business running the application.

On Claude models that support it, the Claude API accepts an entry with `role: "system"` inside `messages`, and that entry carries operator authority. Its typical uses are injected state, such as the lift report, and mode switches, such as "Terse mode enabled - keep responses under 40 words."

```python
messages = history + [
    {"role": "user", "content": "Where should I ski this afternoon?"},
    {"role": "system", "content": "Current state: the summit lift is closed."},
]
```

Models without support reject the request with a 400. The entry cannot open the list, and last position after a user message is valid.